**Q: We reach Claude through Claude Platform on AWS. Are Managed Agents workflow runs limited to the direct Claude API, and which beta header applies?**

They aren't limited to the direct API. Workflow runs, in which the server executes a multi-agent program that an agent wrote, are part of Claude Managed Agents. Managed Agents is offered as a beta on three platforms: the Claude API, Claude Platform on AWS, and Claude Models on Google Cloud (Anthropic managed). Your AWS setup is on that list. The status is beta on all three, and the beta header for Managed Agents is `managed-agents-2026-04-01`.